**Credits excluded from Linked billing**

Linked billing is the beta Claude Platform OAuth feature that charges an app's Claude API requests to a customer's own Claude organization. Some promotional credits from Anthropic can't pay for those requests. Among them are the monthly API credits that come with the Claude Max, Ultra, and Team plans. Credits from Anthropic's partner, VC, and startup programs are ineligible as well. Credit bought in the Claude Console for the billed organization can pay.